**Per-project activity for one day**

Project-level activity for a single day can be read from two paths in the beta organization Analytics API on the Claude platform, and each of them pages its results with a cursor. The shorter path, `/v1/organizations/analytics/projects`, is named Get Project Usage. The longer one, `/v1/organizations/analytics/apps/chat/projects`, is named Get Chat Project Usage. Each is called with the GET method.

```
GET /v1/organizations/analytics/projects
GET /v1/organizations/analytics/apps/chat/projects
```